**Q: Turns out an Owner in our organization switched simulators off, which is why I can't get the iOS Simulator pane in Claude Code Desktop. What exactly do I ask for, and is there anything to do on my end?**

Two steps bring it back, one for each of you. Ask the Owner to turn the **Mobile simulators** toggle back on. After that, quit and reopen Claude Desktop on your Mac. Then ask Claude to run your app in the iOS Simulator. The pane, which is in public beta on macOS, opens automatically when Claude builds, installs, launches, or checks an app in a simulator, and it streams the simulated device's screen live beside your conversation.